**I'm new to skills. I assumed canvas-design from Anthropic can only ever give me one page, so I'd have to start over for each piece in a series. Is that so?**

No. A single page is the default, but the canvas-design skill in the anthropics/skills repository includes a "MULTI-PAGE OPTION" that applies when additional pages are requested. In that case Claude is told to create further pages along the same lines as the design philosophy, the written aesthetic direction it produces first, while making them distinctly different as well. For delivery, the skill allows two forms: the pages can be bundled in the same .pdf, or supplied as many .png files.